Prompt caching on Claude Fable 5.2 is billed at three rates, each quoted per million tokens (MTok). A 5-minute cache write costs $10 / MTok, a 1-hour cache write costs $16 / MTok, and a cache read costs $0.20 / MTok. The read price equals 2.5% of the model's $8 / MTok base input price. That percentage should not be assumed for every Claude model, since cache read pricing differs from model to model.